The five root-cause buckets sort the failures that remain when hill-climbing a Claude-powered app against a fixed eval has stalled. Artifact gap means the model never had a fact it needed. Grader disagreement covers outputs that look correct but are marked wrong. Harness / infra holds cases that broke before a scorable output existed. Structural includes content that exists in the tuned artifact but wasn't reached. Variance applies when pass/fail flips between identical-code runs are as large as the round-over-round delta.